Uninstalling the standalone Claude Science app keeps the user's work in its data folder, which is `.claude-science` in the home folder unless another location was chosen. The work can still be added to Claude at claude.ai/move-claude-science, and the app, which can't be reinstalled, isn't needed for that. Windows has one exception: uninstalling with `--purge` permanently deletes the work, so don't use that flag.